The batching rule of binder-gauntlet, Anthropic's miniprotein binder design workflow in the `life-sciences` repository, is one tool run, or one cluster job, per tool per batch, and never one per candidate. The step catalogue gives two reasons. Loading a model takes longer than scoring one more complex, and on a cluster every job also pays for scheduling and image start-up. It names batches of 50–200 candidates as a good unit.